Logging went live this morning for a genealogy research assistant on Claude Opus 5.6. The developer opened a fresh chat, asked one question about parish records, and saw a count of zero in the new log field. She wonders whether the setup is broken.

Zero is the expected value. The field is `input_transformations`, an array that the beta header `thinking-binding-controls-2026-08-01` adds to Claude API responses. It relates to the prefix check, which verifies that `system`, `tools` and earlier messages still match what came before each thinking block being sent back. A first turn has no earlier thinking to send back, so the array comes back empty, even with `prefix_mismatch_behavior` set to `"drop_block"`.

In Python, her count is:

```python
len(response.input_transformations or [])
```

A single opening message can't exercise the check. That takes a conversation that already holds a thinking block.